**`CLAUDE_CODE_DISABLE_AWAY_TIMEOUT`**

`CLAUDE_CODE_DISABLE_AWAY_TIMEOUT` turns off a behavior of auto mode in the Claude Code terminal. Version 2.1.361 (January 6, 2027) changed auto mode so that after 4 idle minutes at the prompt for a symlink write, Claude does the rest of the work first and then asks again. To switch this off, set:

```
CLAUDE_CODE_DISABLE_AWAY_TIMEOUT=1
```